A senior engineer has a new teammate starting on Monday, and she wants him to understand how a large feature branch changes the application without sitting through an hour at a whiteboard. A written summary would take her most of an afternoon.

Explain by Scrimba, a plugin listed in the Claude marketplace, addresses this kind of need. It lets a user ask their agent to explain anything as an instant narrated slideshow. The listing names several possible subjects: a concept, a document, an architecture, a codebase, or a git branch or PR (pull request). Her branch falls within that list.

To use it, she adds the plugin through the listing's "Add to Claude" link and then asks her agent to explain the branch. The result is a narrated slideshow in place of the written summary.